A comic book distributor has two connectors passing through the same link to Claude, one for orders and one for returns. After a test call to the returns tool, the developer cannot tell which log entry is hers or whether it succeeded.

Two fields in the `request completed` lines of the `mcp-proxy` log of a Claude Enterprise MCP tunnel settle it. `request_host` holds the connector's hostname, so she picks the line for the returns connector. `status` holds her MCP server's response:

- `200` or `202` at the time of the request means that the tunnel works.
- `401` before sign-in is normal.
- Any other status for the call means that she needs to find where the request failed.

An absent line counts the same as a bad status. If nothing appears for her call, she traces where the request failed.